A finance analyst's running session in Claude Desktop is interrupted in the middle of the afternoon, and a restart prompt appears. Minutes earlier, an administrator had removed an old shared folder from the list the app may use.

The list is `allowedWorkspaceFolders`, sent by the company's bootstrap server, the HTTPS endpoint that returns each user's configuration. In Claude Desktop 20.12914.0 or later, three kinds of change to it start to apply before the restart:

- removing a folder
- making a folder read-only
- setting the key for the first time

Any of them can interrupt running sessions, which is what the analyst saw. The app still asks for a restart, because work that is already running can keep its access to folders until then. The administrator should make such edits at a quiet hour and treat the removal as complete only after users have restarted.